Rafael has recently joined the Model Context Protocol (MCP) community and keeps asking colleagues for the same three links, the ones for planning work, for votes and for meetings. He also has an idea for improving one of the sites and wants to know who would handle it.

MCP has three shared services:

- planning at https://plan.modelcontextprotocol.io
- voting at https://voting.modelcontextprotocol.io
- meetings at https://meet.modelcontextprotocol.io

Improving these services is in the scope of the MCP Infrastructure Working Group, which does that work together with the services' current owners. Rafael's idea would therefore involve both the group and the owners of the service concerned. If his suggestion concerns the rules of a vote rather than the voting service, it falls outside the group's scope, because the Infrastructure Working Group does not set voting rules.